Fixing a security vulnerability often breaks functionality that already worked, a problem Anthropic's Semgrep case study calls common. What prevents it, per the case study, is guidance telling developers what to check once a fix is implemented and how to adapt other parts of their project. Semgrep Staff Engineer Bence Nagy said that extra detail comes from Claude. He gave no version in that statement; the only one named in the study is Claude 3.7 Sonnet.